Key and bucket failure emails for Enterprise Frontier Safeguards (EFS) usually go from Anthropic to the platform's organization, not to the platform's customer. They concern an encryption key that is revoked or disabled, or a bucket that fails its daily check. When the customer holds the affected key or bucket, the platform should tell them, so that the customer can fix the failure in their cloud account.